The Azure setup for Claude Desktop on 3P (third-party) with Microsoft Foundry is completed once per Azure subscription. It covers creating a Microsoft Foundry resource, deploying the Claude models, and then obtaining an API key or registering an Entra ID application when the chosen authentication approach calls for one. The administrator needs permission to create resources. For in-app sign-in, the administrator also needs permission to register an application in Microsoft Entra ID.